Context editing, a lever that clears tokens from the prompt after it passes a size threshold, saved no money in either triage job that Anthropic ran on Claude Sonnet 5 on August 19, 2026. The 20-issue job cleared a minimum of 2,000 tokens once the prompt exceeded 20,000, and its cost rose 73%. The long job cleared a minimum of 40,000 once the prompt exceeded 50,000, and its cost rose 4%, which Anthropic counts as no change because it is under 10%. Both configurations kept the three most recent tool uses.